It is Olu's first week as a desktop administrator at an engineering consultancy. His manager has asked for the ordinary enterprise setup of Claude Desktop on the company's cloud, and Olu wants to know exactly which settings to enter.

He starts from the Standard security profile for Claude Desktop on third-party (3P), an example set of configuration keys recommended for most enterprise deployments. It has four keys:

- `deploymentOrganizationUuid`: `<your-org-uuid>`
- `autoUpdaterEnforcementHours`: `24`
- `isDesktopExtensionSignatureRequired`: `true`
- `otlpEndpoint`: `<your-collector>`

Olu replaces `<your-org-uuid>` with the organization's UUID and `<your-collector>` with the consultancy's OTLP collector. The four keys are not a complete configuration, because he must still add the inference-provider keys for his cloud. Since the profile is an example and not a built-in preset, he may adjust the values for his environment.